An office manager named Tomás likes to know what an add-on contains before he installs it. He is looking at a gadget-shopping plugin for Claude and asks two things: which site does it connect to, and what tasks does it cover?

The plugin's marketplace page answers both under "What's included". The Gadget Flow plugin has one connector, named Gadgetflow, which connects to thegadgetflow.com. It also has four skills, each tied to a type of request:

- `compare-gadgets` sets two to five products side by side.
- `filter-gadgets` narrows products by criteria such as budget or brand.
- `find-gadgets` finds gadgets, products or gift ideas.
- `share-gadgets` builds a short list with Gadget Flow links.

So Tomás would be adding a connection to thegadgetflow.com along with skills for comparing, filtering, finding and sharing.